**A system prompt that stays readable when the conversation is rewritten**

Moving a conversation on the Claude Messages API from 5-minute to 1-hour caching normally forces a rewrite, yet a system prompt that had been cached for an hour since the very first request was still read in all 12 trials. Going the other way lost nothing: a 5-minute request on an hour-long conversation read all of it and wrote just the added turn, also 12 of 12. Anthropic measured both on October 21, 2026 with Claude Fable 5.1, Claude Opus 5.5, Claude Sonnet 5.5 and Claude Haiku 5.5. In each case the surviving entries had been written with the 1-hour prompt cache duration.